To spot the Claude Platform documentation tools in a Claude Code tool list, read the start of each full tool name. Look for `mcp__` and, directly after it, a server name containing `claude-platform`. With a server called `claude-platform-docs`, the Claude Platform docs MCP server's search tool shows up in Claude Code as `mcp__claude-platform-docs__search_docs`.